**How `input_tagging` affects prompts after a block**

The value of `input_tagging`, the Claude apps gateway key that tags text for an Amazon Bedrock guardrail (Claude Code v2.1.316 or later on the gateway server), determines what follows a blocked prompt. Under `last_message`, the next prompt in Claude Code can pass, and Claude then receives the blocked prompt as part of the conversation. Under `user_messages`, `all_messages`, or `all_messages_and_system`, later prompts in the session can be blocked too, until the developer removes the blocked prompt.